**I use `claude -p --output-format json` and read `.result`. Sometimes part of what Claude said is missing when it ran something in the background. Where did it go?**

Background work can start another turn, and in that case the `result` field of the `json` output holds only the text of the last turn. On Claude Code v2.1.353 or later, the answers from earlier turns are in an `earlier_results` array, as strings ordered oldest first.

Don't assume the array is always there: Claude Code includes `earlier_results` only when Claude answered in an earlier turn. Your parser should handle its absence, and should read `earlier_results` first, then `result`, to get the answers in order.